**Troubleshooting: "I barely used claude.ai today, but I've reached my five-hour limit"**

**Symptom.** You are on a paid Claude plan, you have sent only a few messages on claude.ai, and you have already reached the session limit, also called the five-hour limit.

**Likely cause.** Work done elsewhere is being counted. Claude.ai, Claude Code and Claude Desktop all draw on the same usage limit, so a long stretch in Claude Code earlier in the day reduces what is left for chat. For the same reason, moving from claude.ai to Claude Desktop does not give you a fresh allowance.

**How to check.** Open Settings > Usage (claude.ai/settings/usage). Under "Current session" you can see how much of the five-hour limit you have used and how much time remains. The page also lists your next weekly reset time.

**What to do.**

- *Wait for the reset.* The five-hour period begins with your first message, and the limit resets in full five hours after that message. If you reach the limit early, you can use Claude again once it resets.
- *Purchase usage credits.* Pro, Max, Ultra, Team and seat-based Enterprise plans can buy usage credits to get more usage.

**Cases where this entry differs.** A verified Ultra account has no five-hour limit, so the session limit cannot be the reason for an interruption there. An organization on a usage-based Enterprise plan has its usage based on consumption.